**Demonstrating a reply during a running tool**

Showing a colleague that an agent can answer while a tool is still busy works better when the tool stays busy for a while. In the Python async tools tutorial for Claude Managed Agents (beta), a 2-second fake deploy may finish ahead of the release note, whereas one minute leaves room for the draft to come first. Create a new session for the rerun, put its ID in `session_id`, and change the pause in the stand-in `run_deploy` to this:

```python
time.sleep(60)
```